**What is fixed and what can change during a Claude Managed Agents session that uses MCP**

Third-party services such as Asana, GitHub and Linear reach an agent through MCP (Model Context Protocol) servers, which expose their capabilities in a standardized way. The settings are supplied at different moments, and each moment has its own rules.

At agent creation, the `mcp_servers` array names the servers to connect to. It has no field for authentication. OAuth credentials go into a vault, Anthropic's credential store, so a reusable agent definition never carries a secret.

At session creation, the vault is attached:

```json
{
  "agent": "agent_abc123",
  "environment_id": "env_abc123",
  "vault_ids": ["vlt_abc123"]
}
```

Every credential in the vault belongs to a single MCP server URL, and that URL is how Anthropic pairs credentials with servers. This attachment is final, because `vault_ids` is create-only.

After creation, `sessions.update()` can replace `agent.tools` and `agent.mcp_servers`, provided the session is `idle`. The change is an override for that session alone, and the stored agent object stays as it was.

One use of that override is narrowing a server's tools. An `mcp_toolset`, the `tools` entry that grants access to one server, becomes an allowlist when it is disabled by default and individual tools are switched on:

```json
{
  "type": "mcp_toolset",
  "mcp_server_name": "linear",
  "default_config": { "enabled": false },
  "configs": [{ "name": "<tool name>", "enabled": true }]
}
```

Here `<tool name>` stands for the bare name that the server reports. These `configs` entries accept `name`, `enabled` and `permission_policy` and nothing else: no `type`, and none of the web settings that `web_search` and `web_fetch` take in the agent toolset.